Someone who needs customer revenue data can ask Claude to find the certified tables that hold it and to say who owns them. Someone about to query a column, such as customer_email in the billing schema, can first ask whether it is classified as sensitive and what policies apply to it. Both requests are sample prompts on the Claude marketplace listing for Informatica, the governed catalog discovery plugin for Informatica Intelligent Data Management Cloud.